**Web tools are disabled on our self-hosted Claude Managed Agents server, so a session can't fetch anything from outside sites, right?**

Not quite. Images and documents sent by URL in a message fall outside your server's web and MCP settings. When the server calls the Claude API with no model gateway, a `url` source in a user message loads, and the Claude API can fetch it from any site even though web tools are off.

This matters because a URL can carry data to the site it names. If your application passes along messages from untrusted sources, inspect the URLs in them before you send those messages to a session. Turning off web tools doesn't perform that check for you.